**I freelance and just got added to a client's Claude Console organization, on top of my own. How do I get the `ant` CLI to work in theirs without disturbing my current sign-in?**

Give the client's organization its own profile. Anthropic's `ant` CLI stores each sign-in under a profile, and a profile keeps its organization and workspace for later sign-ins. Signing in again under your current profile would therefore return you to your own organization.

```bash
ant auth login --profile work
```

If `work` doesn't exist, the sign-in creates it, and you select the organization and workspace in the browser. Naming the profile also makes it the active one.

The alternative is to change your existing profile's organization or workspace and sign in again.